Memory in Claude carries what Claude remembers from chat into Cowork. The Claude changelog gives the reason for this: a user who moves from a conversation to a task doesn't have to re-explain themselves. The carry-over is part of the announcement that the Memory feature works across chat and Cowork in the cloud.